**Q: I've registered our own single-tenant Entra app for the Claude for Outlook add-in. I assume a Global Admin still has to open Anthropic's admin consent link afterwards?**

That link isn't needed when Claude for Outlook runs on your own Entra application, so skip it entirely. Consent happens on your app instead. Open API permissions and add these four Microsoft Graph delegated permissions:

* `Mail.ReadWrite`
* `Calendars.Read`
* `User.Read`
* `offline_access`

After adding them, select "Grant admin consent" for your tenant. Your tenant has then already consented to its own application, which means users get no Microsoft permissions prompt from the add-in.